**How Claude Code chooses an encoding when publishing an artifact**

The first bytes of an artifact's file determine how Claude Code reads it at publish time. UTF-8 is used unless a little-endian UTF-16 byte-order mark is at the start, in which case decoding switches to UTF-16. A decoding failure leads to the same advice either way: rewrite the file as UTF-8. For the marked file, the difference is that the error mentions `UTF-16`.